A missing `sandbox` block in a higher-priority managed-settings source used to cause Claude Code to ignore two settings. Anthropic listed the correction as a security fix in the Claude Code 2.1.126 changelog entry. After the fix, that missing block no longer leads to the two settings being disregarded. The settings in question are `allowManagedReadPathsOnly` and `allowManagedDomainsOnly`.